Priya, a paralegal, spends much of her day drafting and reasoning through questions with Claude, but the documents she cares about sit in her firm's Everlaw database. She wonders whether there is a way to look through that material from the place where she already works.

The Claude marketplace on claude.com has a listing for exactly this. It is titled Everlaw, and its one-line description reads: "Search and explore your Everlaw database in Claude." That matches Priya's need, since the integration is meant for searching and exploring an Everlaw database from within Claude. To get it, she can go to https://claude.com/marketplace/plugins/everlaw and use the "Add to Claude" link, which opens in a new tab.